**Q: Aren't `/loop`, Desktop scheduled tasks, and cloud scheduled tasks all the same thing in Claude Code?**

They are three separate features, and they differ in where the work runs. Desktop scheduled tasks and the `/loop` command schedule work on your own machine. Cloud scheduled tasks, formerly called routines, run in the cloud: on Anthropic-managed infrastructure, or on your organization's self-hosted environment when routed there.

That is why cloud scheduled tasks keep working when your laptop is closed, which makes them the fit for a nightly job that must run while you're away. They are in research preview on Pro, Max, Ultra, Team, and Enterprise plans, and you create them at claude.ai/code/routines or with `/schedule` in the CLI.